**A slow check that used to get cut off after a minute**

Ingrid works on firmware, and she has a script wired into Claude Code that runs around its tool calls to check the code. The full check takes about four minutes. In late 2025 it kept dying at the one-minute mark, so she trimmed it to a handful of quick tests.

Her script is a tool hook, a step that Claude Code runs in connection with tool use, and the limit she hit was the tool hook execution timeout. Claude Code 2.1.3, dated January 9, 2026, changed that timeout from 60 seconds to 10 minutes.

After confirming with `claude --version` that she has 2.1.3 or later, Ingrid can restore the four-minute check, which fits within the longer window. A timeout remained after the change, so a check that needs more than 10 minutes would still exceed that limit.